The CNA TAIWAN NEWS connector for Claude, which opens up the database of Taiwan's CNA (中央社), lists four tools whose names begin with `cna-news-`. They are `cna-news-latest-category`, `cna-news-latest-newslist`, `cna-news-qsearch` and `cna-news-single`. These four form the news group within the connector's tool list, separate from its photo, video, fact-check and render tools.